**Why demand-letter terms are set per matter**

Tone and terms in a demand letter vary case by case, so a firm-wide or practice-wide default should not decide them. To enforce this, a letter's tone, response window, marking and signer are confirmed for the specific matter before the pre-draft checklist starts. If the intake file has a `## Posture` section, that supplies the starting answers; otherwise the user is asked directly, and any missing posture is recorded at that point. These instructions to Claude come from the `demand-draft` skill in Anthropic's litigation-legal plugin, published in the claude-for-legal repository.